**Q: Command to start the on-demand runner orchestrator for Claude Code self-hosted environments?**

Use the `orchestrator` subcommand, and pass it the environment secret and a hooks directory:

```bash
claude self-hosted-runner orchestrator \
  --environment-secret-file /etc/claude/environment-secret \
  --hooks-dir /etc/claude/hooks
```

The directory given to `--hooks-dir` must contain an executable script named `spawn-runner`. The orchestrator polls Anthropic for spawn requests, one per session queued with no runner available, and runs that script for each so it can submit a workload that boots a runner. Self-hosted environments are in public beta on Team and Enterprise plans, and an Owner enables them by turning on **Allow self-hosted environments** on the **Cloud environments** admin page.